**`Needs input` after a shutdown in agent view**

`Needs input` is one of the states that agent view, Claude Code's research-preview screen for background sessions, can give a session after the machine was shut down. Two situations produce it. In the first, Claude had ended its turn in the background and was waiting for you to answer, fix, or retry something. In the second, such a turn had ended, you had attached to the session (opened its full conversation) and typed your answer, and Claude was still working on that answer when the machine went down.